During a recorded coding tutorial, Marcus scrolled past a configuration file and his Claude API key was visible on screen for several seconds. The video is already published. He wants to shut that credential off and needs the exact clicks.

Revoking a key happens in the Claude Console, and Anthropic recommends doing it immediately whenever a key may be compromised. Marcus follows four steps:

1. Log into the Claude Console account.
2. Open the API keys page at platform.claude.com/settings/keys.
3. Find the key that appeared in the video and click the menu next to it, which looks like three horizontal dots.
4. Select "Delete API key."

If his tutorial project still needs access to Claude, the "Create key" button on that same page generates a new key, which he should save somewhere secure such as a secrets management system.